Before trusting a backup of a session's `/workspace` on self-hosted Claude Managed Agents, confirm two things. First, the `tar` command that made the copy printed no error. Second, the files you expect are really in the archive. This matters ahead of steps such as archiving the session, which can't be undone and can remove the volume. The command that lists the archive's files for the second check is `tar -tf`.